**Doing too much host preparation breaks memory mounting**

Creating a store's folder in advance looks helpful, but a self-hosted Claude Managed Agents worker (beta) treats any existing item at that path as grounds to fail the work item. Even an empty `/mnt/memory/user-preferences` triggers it. What the worker does need before it starts is a parent directory that its user can write to. On hosts other than macOS, which has a different procedure, one line creates `/mnt/memory` and sets its owner:

```bash
sudo mkdir -p /mnt/memory && sudo chown "$USER" /mnt/memory
```